AI Fluency for Small Businesses is a course that Anthropic created with PayPal and released alongside the launch of Claude for Small Business, its Claude Cowork plugin. The course focuses on the workflows, tools and broader needs of small business owners. According to Lina Ochman's September 10, 2026 article, it also gives tactical guidance on building discernment about AI outputs.